**The plugin that isn't in the list**

Bea, a platform engineer, wants Claude Code to flag things she overlooked. She opens `/plugin` on v2.1.287 and can't find the built-in plugin for it. Her team connects through an LLM gateway.

The connection explains it. The plugin is the "You should know" mod. If it is available for the organization, `/plugin` lists it when the session connects to the Claude API directly with a claude.ai account or a Console API key. It isn't listed through an LLM gateway or a Claude apps gateway, or when the key comes from an `apiKeyHelper`.

A direct connection isn't always enough. The mod also stays unlisted in a session that doesn't fetch the feature flags it depends on, such as one with `DISABLE_TELEMETRY` set, and in a first session after an install or upgrade whose flags haven't arrived yet.